# How much each signal proves when you script EFS storage

A Python script that sets up an Amazon S3 bucket for Enterprise Frontier Safeguards (EFS, in beta) customer-owned storage receives several signals, and they carry different weight.

```python
client = anthropic.Anthropic()

storage = client.beta.organization.external_storage.activate(
    "estrg_01SDCCSbTxrXDpWc1phhtcfK"
)
print(storage.status.type)

workspace = client.beta.organization.workspaces.update(
    "wrkspc_01JwQvzr7rXLA5AGx3HKfFUJ",
    inference_data_privacy={
        "safeguards_storage": {
            "type": "external",
            "external_storage_id": "estrg_01SDCCSbTxrXDpWc1phhtcfK",
        },
        "human_review": {"type": "disabled"},
    },
    betas=["efs-2026-10-01"],
)

privacy = workspace.inference_data_privacy
if privacy and privacy.safeguards_storage:
    print(privacy.safeguards_storage.type)
```

The first call has no body, and Anthropic runs its checks during it. The second, `POST /v1/organizations/workspaces/{workspace_id}`, attaches the bucket so that the workspace's Sealed Safety Data is stored there. The first attach to succeed ties the bucket to the caller's organization, which should be treated as permanent.

| Signal | What it establishes |
| --- | --- |
| Status `available` | All activation checks passed, and the bucket is ready to attach. |
| 400 from activation with no `error.details.error_code` | Anthropic refused the AWS account ID, bucket name, or region. The `message` says what to do. |
| `error.details.error_code` on a failed attach | The cause, such as `storage_not_attachable`. With a documented attach code, nothing changed unless the `message` lists saved changes. |
| Status `active` | The attach request succeeded. It doesn't show that the attach has taken effect. |
| Workspace read-back | The saved storage type. It doesn't show that the attach has taken effect either. |
| New objects under `slab/` or `safeguards-data/slab/` | The attach has taken effect. |

The last row has two limits. Anthropic's servers adopt the change at different times, so send only test requests with no sensitive data until 10 minutes after the first new object. In a bucket that another workspace already sends data to, new objects don't confirm this attach, so ask your Anthropic account team before real traffic starts.